A developer who wants both cited sources and schema-shaped JSON from one Claude API request cannot have them: pairing citations with a schema constraint fails with a 400 error. Adding web search on Claude Opus 5.6 or Claude Sonnet 5.6 is allowed, yet no citations appear in the JSON. Message prefilling is ruled out as well. Batching through the Batches API, streaming the reply, counting tokens and using extended thinking all remain available. These are the compatibility rules for structured outputs.